**The `VideoProcessor` class**

`VideoProcessor` is a class in the Zoom Video SDK for Web that lets a developer intercept video frames and modify them before transmission. The Video SDK Web reference in the partner-built Zoom plugin (anthropics/knowledge-work-plugins) presents it as the tool for custom effects and names custom overlays, effects and face detection among its uses. Its API documentation is linked at https://marketplacefront.zoom.us/sdk/custom/web/classes/VideoProcessor.html.